An attorney joining a law faculty to run a criminal defense clinic has not settled how closely to check student work before it goes out, and fears locking in the wrong answer. Part 3 of the cold-start interview in Anthropic's legal-clinic plugin, which the skill calls the key design question, asks him to choose one of three supervision styles: a formal review queue, configurable flags with informal review, or lighter-touch.

His choice feeds `/supervisor-review-queue` and the flag-triggering logic across `/draft`, `/client-letter` and `/status`. A formal queue turns the queue skill on, configurable flags only surface triggers, and lighter-touch suppresses the queue entirely. The decision is reversible: he can change it later by editing CLAUDE.md, the file the interview writes at `~/.claude/plugins/config/claude-for-legal/legal-clinic/CLAUDE.md`.